Writing a handover note for his successor, an IT manager at a publishing house wants to separate the cost controls that were already in place from those that arrived in the summer. Anthropic drew that line itself when it announced new analytics and cost controls for Claude Enterprise on July 2, 2026.

Four kinds of control already existed: spend caps at every level; access and model routing; a usage analytics dashboard with exports and an Analytics API; and effort controls. The July 2 additions, which were richer admin analytics, model-level entitlements and spend alerts, built on those. Anthropic described them as "the newest additions to a control surface we've been building on for months." His note can therefore list spend caps and the Analytics API as earlier features, and the spend alerts as new on that date.